Shorter drug development timelines need not come at the cost of the quality standards that ensure patient safety, in the view of one pharmaceutical executive who spent 20+ years as a transplant surgeon. He said that reliable AI agents can help streamline operational complexity across functions such as Clinical Operations, CMC and Safety. The view belongs to Dr. Eliezer Katz, Chief Medical Officer of Eledon Pharmaceuticals, speaking in Anthropic's Bluenote case study.